**Where tools run during a WSL session**

Windows, rather than the WSL distribution, is where an MCP server or connector executes during a WSL Code session in a third-party (3P) deployment of Claude Desktop. The tool policy and MCP settings of a local session govern it there too. This arrangement dates from 2026-11-24, when v7.37095.0 gave WSL sessions access to connectors, people's own MCP servers and some, though not all, of the app's own tools.